"Scam" or "legitimate" is all a job board needs to hear about each new posting, so its developer allowed only a handful of tokens for the reply. That worked on Claude Haiku 4.5. After the switch to Claude Haiku 5.5, the requests are still accepted, yet some come back with no verdict.

The cause is the way `max_tokens` is spent. Old values stay valid on Claude Haiku 5.5, but thinking tokens count toward the limit. Adaptive thinking, where the model decides when and how much to think, is on by default. A tight limit can therefore be used up by a `thinking` block, and the response stops before any text appears.

The developer should revisit `max_tokens` and leave room for thinking plus the one-word answer. Setting the `effort` parameter is the way to trade response quality against speed and cost.